**Recognizing a vault credential in an API response**

An ID that starts with `vcrd_`, next to `"type": "vault_credential"`, marks a credential stored in a Managed Agents vault. In the Claude API this object is named `BetaManagedAgentsCredential`, and it is what the beta Create a Credential call (POST `/v1/vaults/{vault_id}/credentials`) hands back. A developer who looks in it for the token or secret that was just submitted will not find one, because responses never include sensitive fields.

```json
{
  "id": "vcrd_011CZkZEMt8gZan2iYPQfSkw",
  "type": "vault_credential"
}
```

The excerpt shows only the two identifying fields of the object.